**Removing the advisor from an older `coordinator` agent**

*We set up our Claude Managed Agents agent a while back and its `multiagent` block is still type `coordinator`. How do we drop the advisor without migrating?*

On the older `coordinator` type in Managed Agents (beta), the advisor, a model that the primary thread consults mid-turn, is an entry in the block's `agents` list. Update the agent by sending its `multiagent` block again, keeping the type as `coordinator`, with the advisor entry taken out of `agents`. If the advisor was the only entry in that list, send this in the update instead:

```json
{"multiagent": null}
```

Avoid the `multiagent_20261001` block with a disabled `advisor` here. That form is for agents already on the newer type, and switching types replaces the whole block.